**Why would a correct late result come back as a 404? My video export tool takes several minutes, and I use `thread` in the Claude Messages API.**

The thread has probably expired. Message threads are short-lived, so an async tool call that runs for minutes can still be working after its thread is gone. When you then send the late result (the result that you deliver after first reporting the call as running), the request returns a 404 error.

What to do depends on how often this happens. If most of your late results would arrive after the thread has expired, as is likely with slow exports, stop using `thread` for that conversation and send the conversation without it. For an occasional 404, replay the conversation from your own copy in a new create request that includes the result.